A product manager is deciding whether to sprinkle small AI helpers over separate features or to build something that spans her whole application, and she looks for a company that faced the same fork. Postman did. According to Anthropic's case study, Postman wanted to address manual API work not by bolting AI onto individual tasks, but by building an AI-native experience that had full context of a developer's workflow and could act across the entire platform.

Two conditions framed that aim. API work was split into separate manual steps in which an upstream change could ripple through the rest, and AI agents are becoming primary consumers of APIs alongside human developers. Postman's AI-native assistant for this work is Agent Mode, which Claude models power as the default selection.